`scope` and `source` are two fields of `spend_summary` in the example response of Get Spend Limit Increase Request, a beta organization endpoint of the Claude API. Each is an object rather than a plain string, and in the example each has `type` `"user"` plus a `user_id`:

```json
"scope": {
  "type": "user",
  "user_id": "user_01WxYzAbCdEfGhJkMnPqRsTu"
},
"source": {
  "type": "user",
  "user_id": "user_01WxYzAbCdEfGhJkMnPqRsTu"
}
```